**Q: What search options does Claude get with `Grep` in the TypeScript Agent SDK? I mainly want only the matching text back, not entire lines.**

`Grep` is built on ripgrep and supports regex. For your case, the `"-o"` flag prints only the matched parts of each line, and it requires `output_mode: "content"`.

```json
{
  "pattern": "TODO\\(\\w+\\)",
  "output_mode": "content",
  "-o": true
}
```

In `GrepInput`, only `pattern` is required. The optional strings are `path`, `glob` and `type`, and `output_mode` takes `"content"`, `"files_with_matches"` or `"count"`. The optional booleans are `"-i"`, `"-o"`, `"-n"` and `multiline`. The optional numbers are `"-B"`, `"-A"`, `"-C"`, `context`, `head_limit` and `offset`.